**Connect storage** is the Claude Console flow that a company follows to connect its bucket when offering Enterprise Frontier Safeguards (EFS) to customers. It sits under **Storage destinations** on the Data retention page (platform.claude.com/data-controls/retention), with **Organization** selected at the top. The company goes through it together with its cloud team, since one part of customer-owned storage setup takes place in the cloud account.